Beside each streamed answer, a genealogy app shows a side panel with the archive page that was read. The panel stays empty: the developer's parser waits for text fragments to accumulate, as it does for the URL, and has no way to match a page to its request.

In a streamed Messages API response using the web fetch tool, the result comes with its content already inside the `content_block_start` event:

```sse
event: content_block_start
data: {"type": "content_block_start", "index": 2, "content_block": {"type": "web_fetch_tool_result", "tool_use_id": "srvtoolu_xyz789", "content": {"type": "web_fetch_result", "url": "https://example.com/article", "content": {"type": "document", "source": {"type": "text", "media_type": "text/plain", "data": "Article content..."}}}}}
```

The parser should read the page text from `data` in the document's `source` when this event arrives. For matching, `tool_use_id` equals the `id` of the earlier `server_tool_use` block that made the call, here `srvtoolu_xyz789`. Storing that `id` when the call opens ties each fetched page to its request.